Every Monday at eight, a reminder pops up on Dev's phone telling him to start the same chore he did last Monday. He manages a customer support team, and when the morning gets busy he snoozes the alert and the chore slips to Wednesday. The reminder only nags him, and he still has to kick off the work himself.

Claude Cowork offers a better arrangement: recurring tasks. A recurring task is one that a user sets up to repeat, and it runs automatically on the user's preferred schedule. Dev chooses the timing that suits him, and the task runs without his having to start it each time.

Because Claude Cowork handles complete, multi-step work, Dev can delegate the chore to Claude and keep his Monday mornings for his team. Setting up recurring tasks is demonstrated in the Claude Academy video "Delegating and scheduling tasks in Claude Cowork."